One company runs two Claude features and wants a smaller bill for both. Its job-ad rewriter has never had a test set. Its résumé-to-role matcher has a scored eval and is already being tuned in rounds.

The `/claude-api` skill has two guides for reducing cost, and the presence of an eval decides between them. The cost-optimization guide is a checklist for when there is no eval, so it fits the job-ad rewriter.

The matcher sits inside an eval hillclimb, the `/claude-api hillclimb` loop of changing the app, rerunning the eval and comparing results. There the cost-hillclimb guide applies in place of the checklist, and it is read before rounds are planned. It narrows the loop to the cost objective with a lever search order that begins with caching health and a prompt audit, pre-registered adoption gates, and cost-specific stopping rules.